Anthropic's 2026 Agentic Coding Trends Report predicts a role transformation for software engineers "from implementer to orchestrator." An orchestrator, in the report's sense, directs AI agents rather than primarily writing code by hand. The report expects the primary human role in building software to consist of orchestrating AI agents that write code, evaluating their output, providing strategic direction, and ensuring the system solves the right problems for the right stakeholders.